Before comparing six model configurations overnight, a legal-tech product manager reads twenty answers his scorer rejected. Four of them look perfectly correct to him, and he wonders whether to run the comparison anyway.

Under the audit checklist in Anthropic's eval-audit-and-sweep skill, he should fix the scorer first. The checklist has Claude sample predictions the grader marked wrong and read them, noting that in many evals a surprising share of "failures" are correct answers the grader missed. If more than roughly one in ten sampled failures appear to be grader errors, the grader should be repaired before any sweep, the run across models and settings. Four in twenty is above that line. Otherwise the sweep partly measures which model happens to match the grader's blind spots.